# How Tome's AI sales assistant turns data into an account strategy

Before approaching an important prospect, a sales rep has to learn what that company is trying to achieve. Ves Stoyanov, Head of AI at Tome, described the task in three parts: understanding the owners' strategic priorities and initiatives, how the product relates to them, and the usual approaches to potential clients. He estimated that the process "takes in the order of a few hours if you have to do it manually, in the depth that you would go for your important clients."

Tome, which Anthropic's customer case study lists as a small North American software company, automates this work with an AI sales assistant powered by Claude through the Claude Platform. The assistant's purpose is to synthesize large amounts of information and uncover key strategic insights about a target account, that is, a company the rep hopes to sell to.

## Inputs

Tome draws on two kinds of material. The first is data from a company's own sales and marketing stack, the set of tools those teams use. The second is external material such as financial filings, websites and news. Claude analyzes the combined information.

## Outputs

From its analysis, Claude generates four things:

1. A concise summary of the target account.
2. An identification of the account's key strategic initiatives.
3. Recommendations for positioning the product based on those initiatives.
4. Suggestions of key decision makers to contact.

The third output depends on the second, since the positioning advice is built on the initiatives that Claude has identified.